To reuse as much code as possible across the browser, command-line and terminal versions of the MCP inspector, the Inspector V2 Working Group of the Model Context Protocol community is designing one shared layer of MCP and protocol interfaces. Its charter expects the design of that layer to be finalized by the end of Q1. The layer is called Inspector Core, and Bob Dickinson owns the work item for its shared-code architecture.